Teams that deploy a Claude Enterprise MCP tunnel with Argo CD, Kustomize or plain `kubectl apply` fall back on the Helm steps for connect token replacement when no tool-specific steps exist. Those Helm steps are written for `values.yaml` and an install called `mcp-tunnel`; if yours has a different install name, put it wherever `mcp-tunnel` appears. On Docker Compose, change to the deployment directory of the install before running commands. An individual step can override any of these conventions.